Olga is building a product picker for a Zoom partner's storefront and assumed that fetching the list of things to sell would be a plain GET request. In the Zoom Commerce API it isn't. The Commerce reference in the partner-built Zoom plugin (GitHub repository anthropics/knowledge-work-plugins) lists the catalog call in the Product Catalog tag as a POST:

```
POST https://api.zoom.us/v2/commerce/catalog
GET  https://api.zoom.us/v2/commerce/catalog/{offerId}
GET  https://api.zoom.us/v2/commerce/pricebooks
```

`getOffers`, the POST operation, gets the Zoom Product Catalog for a Zoom Partner. `getOfferDetail` gets the details for a Zoom product or offer identified by `{offerId}`, which suits the page shown when a shopper selects an item. `downloadPricebook` gets the pricebook in a downloadable file. These three operations make up the whole tag.